**Tidy-looking names that stop a submission**

Anselm, an operations lead, likes capitalized folders, so he organized his team's plugin with `Hooks/` and `Skills/`, and he saved each skill's main file as `skill.md`. After he selects **Validate** in the Claude plugin directory's developer portal, the report blocks the plugin.

The directory's component checks confirm that Claude Code can load each hook, skill, command, and agent file in a plugin. One of them requires component folders and files to use the exact spelling and capitalization that Claude Code expects. A mismatch blocks the plugin, and every finding marked **Blocking** must be fixed before submitting.

Anselm makes three renames:

- `Hooks/` becomes `hooks/`
- `Skills/` becomes `skills/`
- `skill.md` becomes `SKILL.md`

Those two folder names are lowercase, while the skill file's name is uppercase with a lowercase `.md` extension.